**Precedence of `CLAUDE_CODE_PROMPT_CACHE_TTL`**

`CLAUDE_CODE_PROMPT_CACHE_TTL`, which sets the prompt cache TTL (time to live) of Claude Code's main conversation to `5m` or `1h` in v2.1.242 or later, outranks two other controls and yields to one. It takes precedence over the `promptCacheTtl` setting and over the `ENABLE_PROMPT_CACHING_1H` environment variable. It is itself overridden by `FORCE_PROMPT_CACHING_5M`, so check for that variable when the TTL you chose does not seem to apply.